A support ticket bot at a furniture maker is being replaced. Before shutting it down, Daniel needs to inspect the old bot account's entry in the support team's area, edit it during the handover and finally take it out.

One service account inside one workspace is reached, in the Anthropic Python SDK, at /v1/organizations/workspaces/{workspace_id}/service_accounts/{service_account_id}. The methods sit on `client.organization.workspaces.service_accounts`. `retrieve(service_account_id, *, workspace_id)` is a GET and `update(service_account_id, *, workspace_id, **params)` is a POST, both returning a `ServiceAccountWorkspaceMember`. `remove(service_account_id, *, workspace_id)` is a DELETE and returns a `ServiceAccountRemoveResponse`. The bare `*` in each signature makes `workspace_id` keyword-only, so Daniel passes it by name after the service account's ID.

```python
# client is the SDK client; params holds the request's parameters
accounts = client.organization.workspaces.service_accounts
entry = accounts.retrieve(service_account_id, workspace_id=workspace_id)
entry = accounts.update(service_account_id, workspace_id=workspace_id, **params)
removed = accounts.remove(service_account_id, workspace_id=workspace_id)
```